**Per-turn reminders and lossy round trips**

Per-turn reminders that are injected into a request and stripped afterwards break preserved thinking, the Claude API check on models such as Opus 5.5 and Claude Haiku 5.5 that matches each `thinking` block to the conversation that produced it. A lossy round trip does too: converting the transcript into the app's own message types and back, losing something on the way. Both are indirect edits, and both leave the history different from what was sent originally.